Repository settings are not a source of proxy or TLS variables when the Claude Desktop app manages the provider connection. In that case Claude Code ignores those variables in repository settings. Examples of an app-managed connection are a third-party provider and Cowork on your machine. With Claude Code v2.1.217 or later, use managed settings for Cowork, and managed settings or `~/.claude/settings.json` for the Code tab on a third-party provider.